**`parentSettingsBehavior` in Claude Code**

`parentSettingsBehavior` is a Claude Code managed key that governs parent settings, the managed settings passed in by a host application such as Claude Desktop, an IDE extension or an Agent SDK app. Setting it to `"merge"` in the highest-priority managed source merges them with the admin policy:

```json
{ "parentSettingsBehavior": "merge" }
```

Claude Code filters parent settings, yet some keys that pass the filter can grant access. The host's permission allow rules and sandbox allowlists apply unless the `allowManaged*Only` locks are also set. Those locks don't cover every key, and `availableModels` is one they leave out.